**Worked example: a referral surface in the `/scaffold-commerce-agent` interview**

Suppose a team is starting a shopping agent that lists other sellers' offers and sends the customer elsewhere to buy. They run `/scaffold-commerce-agent`, from the commerce-builder Claude Code plugin in anthropics/commerce-agents.

*Posture.* The interview offers a single store (the default), a marketplace where third parties author the listings, or a referral surface. The team picks the referral surface, which owns no cart, payment, or order lifecycle.

*Systems.* The interview assigns one system to each backend method. A shopping agent has catalog and search, cart, orders, profile, policy content, and fulfillment. Each is marked live, sandbox, not wired yet (the default), or absent, meaning the business has no such system. The team marks cart and orders absent. Had they supplied a data export, the backend would be fixture-backed.

*Checkout.* Marking those systems absent removes `checkout` along with the cart. The handoff to the seller is then the deployment's own presentation extension. In the other postures, the purchase after the `checkout` card finishes through the app's own checkout route, the platform's hosted checkout URL, or one handoff per seller on a marketplace.

*Flows.* The shopping role has five flows, and the default is to copy and index all five. A flow whose tools sit on a system that is absent or not wired stays unindexed. Customer-care needs orders and policy content, so here it is copied but not indexed. Purchase-research opens with `search_policies`, so it too stays unindexed if the system behind that tool is not wired.

*Surface.* The team's UI renders `ui` events, so its renderer mode is recorded as `components`.